"Knows everything up to November 2025," reads the footer of a houseplant-care chatbot that runs on Claude Opus 4.5. Its developer took that month from the model's launch, which is the wrong date for the claim.

Three dates describe Claude Opus 4.5, and each means something different. November 24, 2025 is the release date. August 2025 is the training data cutoff, the point through which its training data runs. May 2025 is the reliable knowledge cutoff, defined as the date through which the model's knowledge is most extensive and reliable.

A footer that tells users how current the answers are should therefore cite May 2025. The line will need another edit soon, because Claude Opus 4.5 is deprecated and retires on January 22, 2027. Its recommended replacement, Claude Opus 5.6, has a reliable knowledge cutoff of October 2026.